**What do I actually type into Claude Cowork to get the whole offer package?**

With your working folder selected (the one holding the candidate summary, offer template, comp approval, and benefits one-pager), paste this prompt:

```
Put together the offer package for our finalist. Fill out the offer fields for my review, draft a warm email to the candidate that sets up the call, and build a short HTML presentation I can screenshare on the offer call covering the role, the numbers, and why we're excited about them.
```

Claude Cowork returns three things and writes them to the folder: the filled offer, the email draft, and the HTML deck. The prompt works whether or not you have the Human Resources plugin installed.